Fifty-nine operations, spread over 46 path templates, make up one Zoom API product area. They fall under six tags. Dashboards is the largest with 26 operations, followed by Accounts with 11 and Roles with 8. Data Requests and Information Barriers have 5 each, and Survey Management has 4. These figures describe the Zoom Accounts API as counted in `references/accounts.md`, the endpoint inventory in the rest-api skill of the partner-built Zoom plugin for Claude.